During code review, Kwame spots what looks like a bug: server functions for the chart tools accept arguments and never use them. He also wonders whether dragging a chart control sends a new request to the agent.

In the copilot-kit-ag-ui quickstart, a finance assistant built on a Claude Managed Agent in the anthropics/claude-quickstarts repository, the unused arguments are deliberate. The four visual tools are render-only: their result is the rendering itself. Each handler passed in `backendTools` to the `@ag-ui/claude-managed-agents` adapter therefore ignores its input and returns a "rendered to the user" acknowledgement.

Dragging a slider does not involve the agent. The agent supplies the starting numbers, and the sliders recompute the charts client-side without another agent turn. The SVG charts, sliders and client-side finance math are in `web/src/viz/`.